A magazine hooks its editorial agent up to its publishing system through an MCP server, with tools to list drafts, edit drafts and send the subscriber edition. The vendor ships new tools from time to time without notice.

In Claude Managed Agents (beta), configure the MCP toolset in two layers. Put the `always_ask` permission policy in `default_config`, so any tool lacking its own policy waits for approval, including one the server adds later. Then set `auto`, where the Managed Agents server evaluates each call, tool by tool in `configs`. That applies to read-only tools like listing drafts and to data-changing tools like editing. Use `always_ask` on a data-changing tool whose changes outside the sandbox cannot be undone, such as sending the edition.

Custom tools, which your application runs, follow a similar rule: `auto`, or `always_ask` if their effects are irreversible or relayed end-user text alone should not run them.